Promptfoo, the evaluation tool used in the Retrieval Augmented Generation (RAG) cookbook of Anthropic's claude-cookbooks repository, needs node.js and npm installed on the system. There are two ways to use it: install it with npm, or run it directly with npx. The cookbook's evaluation guide takes the second route, so its commands begin with `npx promptfoo@latest`, as in this one:

```
npx promptfoo@latest view
```